Months after the retirement of a Model Context Protocol (MCP) feature was agreed, a security advisory against that feature is published, and it cannot be mitigated in place. Kenji, a contributor, wants the feature gone sooner and wonders whether to edit the finished proposal.

SEP-2596, MCP's feature lifecycle policy (created 2026-04-17), covers this under expedited removal, which shortens the twelve-month deprecation window for an active security risk. The Core Maintainers must approve it under the governance decision process, and where the approval is recorded depends on timing. Normally it goes in the deprecation SEP, the proposal that retires the feature. If the risk surfaces after that SEP is already Final, it goes in a short expedited-removal SEP that references the original.

Kenji's situation calls for the second form. The shortened window MUST still leave at least ninety days between deprecation and earliest removal.